**Getting a skill onto the Claude API**

Developers building on the Claude API need a way to install the Agent Skills they write, meaning folders that package domain expertise around a SKILL.md file. Installation differs by surface. Claude Code users place the folder in a skills directory, and claude.ai users upload a zip. On the Claude API, Anthropic's instruction is to upload the skill through the Skills API.